Dana runs the observability stack at a software company. Team leads keep asking who is using the Claude desktop app, and she has been collecting answers through a spreadsheet that people forget to fill in.

Claude Desktop on third-party (3P) has an OpenTelemetry export that fits her goal. The export goes to the organization's own collector, not to Anthropic, so the data arrives in infrastructure that Dana's team operates. It also identifies the user directly. That makes it different from the random device identifier in the `ant-did` file, which holds no name or email address and which the app sends to Anthropic while essential or non-essential telemetry is on.

The configuration key related to this user attribution is `endUserAttribution`, so Dana should review that key when she sets up the export to her collector.